The developer of a photo editing app has hundreds of help articles for a Claude chatbot to draw on. She keeps a hand-written table that maps keywords to articles, and when nothing matches, she attaches the whole library to the prompt.

Retrieval Augmented Generation (RAG) replaces this workaround. First, an embedding model converts the information into vector representations. Models from Voyage AI by MongoDB are one example. Then, as each customer query arrives, the system dynamically retrieves the relevant information for it, so the prompt does not need all possible context every time.

For her app, the help articles are what gets converted. A question about exporting layers brings in the export material, which goes into the prompt for Claude. This design makes the support system more scalable and responsive. Anthropic's cookbook has a RAG recipe with a worked example.